**I maintain a repo where a lot of people have push access, including some I barely know. Is it safe to turn on the Claude Security plugin's PR review there?**

Anthropic's warning says not to. Pull request review in the Claude Security plugin for Claude Code, announced in beta on Nov 24, 2026, should be used only in a repository where you trust everyone who can push.

The reason is that the pull request's own contents can influence the review. Text or code in a pull request can steer the scan, have the scan run that code, and use the credential of the GitHub Actions job. A repository with push access for people you don't trust fails Anthropic's condition.